**My coworker sees admin pages in the Claude for Government portal that I don't. What views are there, and who gets which?**

The Claude for Government portal has three views, and your role determines which ones you can reach:

- **Tenant**: for tenant administrators, who manage the agency's overall deployment
- **Organization admin**: for organization owners and tenant administrators
- **Account**: for everyone

Anyone who is neither an organization owner nor a tenant administrator gets only the Account view, which likely explains the difference with your coworker. People who can reach more than one view switch between them using the link in the page footer.